**We tested a shifting MCP tool list on Claude Fable 5.1 and nothing broke, so the whole Fable family is fine, right?**

That result doesn't carry over to Claude Fable 5.2. With the MCP connector, a tool list that differs from one request to the next counts as an edit for Claude Fable 5.2 thinking blocks, meaning it breaks preserved thinking's check that the earlier conversation is unchanged. For Claude Fable 5.1 and Claude Opus 5.5 blocks, the same change is not an edit, which explains your clean test.

On any model with preserved thinking, test the integration or pin the server's tool list where pinning is supported. The instructions are under "Pin an MCP server's tool list" at `https://platform.claude.com/docs/en/agents-and-tools/mcp-connector.md`.